Long command lines bother the developer at a coffee-subscription service, so he plans to tidy his setup script by sending the authentication block to `ant` through standard input. The script gives a support agent its own access to an MCP server.

He should keep that block on the command line. The script creates a `wag` credential for workload authorization grants (WAG), a beta feature of Claude Managed Agents available by request, and some `ant` releases silently drop `scope` when it arrives through standard input. The `--auth` flag avoids this:

```bash
ant beta:vaults:credentials create \
  --vault-id vlt_011CZkZDLs7fYzm1hXNPeRjv \
  --display-name Tickets \
  --auth '{type: wag, mcp_server_url: "https://mcp.example.com/mcp", scope: "tickets:read"}'
```

A lost `scope` matters, because without it the authorization server applies its default scope or refuses the request. The field is also immutable, so a fix means replacing the credential.